`Secret {namespace}/{name} records key {key}` is the one log message that justifies deleting an environment's Secret in self-hosted Claude Managed Agents on Kubernetes. It comes from the Job that checks each environment's key against the database. When you see it, delete the Secret that it names:

```bash
kubectl -n <namespace> delete secret <name>
```

Then run the server's `helm upgrade` once more, which recreates the Secret with a new environment key. If the Job logs a different error, leave the Secret in place and fix that error.